A vague answer during the Small Business plugin's onboarding interview earns the owner at most one follow-up question, after which Claude stops probing. The seven questions themselves are posed singly, each held back until the owner has fully answered the previous one. Both pacing rules are written in the onboarding checklist of `smb-onboard`, the skill that Anthropic's plugin uses to interview the business owner.